**Q: Where do I get the org:admin token for listing a federation rule's workspaces?**

There are two ways to get the OAuth access token that the Claude API's List Federation Rule Workspaces endpoint (`GET /v1/organizations/federation_rules/{federation_rule_id}/workspaces`) requires. The first is to log in from the command line and request the scope:

```bash
ant auth login --scope org:admin
```

The second is to obtain the token through a workload identity federation rule. Whichever route you take, the token must have the `org:admin` scope. An Admin API key cannot stand in for it, since this endpoint does not accept Admin API keys.